**Q: We've used Anthropic's Excel and Word Skills through the Claude API and like them, but our team has its own specialized workflows. Are we stuck with the built-in set?**

You aren't limited to it. Agent Skills extend Claude with specialized expertise, and Anthropic's pre-built ones (`pptx`, `xlsx`, `docx`, and `pdf`) cover presentations, spreadsheets, Word documents, and PDFs. Beyond those four, you can create custom Skills that carry expertise specific to your own domain.

For worked examples of building your own, go to the Agent Skills Cookbook at https://platform.claude.com/cookbook/skills-notebooks-01-skills-introduction.